# Glossary for hillclimb state schema v2

These entries define terms used by hillclimb eval reporting, part of the Claude API skill's eval tooling, which turns an eval run directory into `report.html`.

**`state.json`.** The JSON file that an adapter (the code that reads the run directory) hands to the renderer (the code that writes `report.html`). Field names use `snake_case`, and the order of array elements is kept.

**`schema`.** The top-level version marker. Its value for version 2 is the string `"hillclimb/v2"`.

**Adapter tolerance.** The leniency of the built-in `adapter.load()` toward files on disk. The v2 schema describes what the adapter emits, not a rigid layout that its input has to match.

**Inferred metrics.** What the built-in adapter falls back on when the input file `_state.json` lacks `metrics`: it takes the union of the `grade` keys and treats those as the metrics.

**`source`.** An optional provenance object, drawn in the report as a grey header bar. Its four fields are `path` (the relative path of the data dir), `n_files`, `content_sha` and `generated_at` (ISO 8601).

**`content_sha`.** A sha256 digest taken over the sorted pairs of (relpath, file-sha).

**`strtab`.** A string table that exists only in the data embedded in `report.html` and never in `state.json`. A string of 1 KB or more that recurs across transcripts is kept there once.

**String reference.** The marker `"\u0001S:<key>"` that stands in for such a string in the embedded data. `hc-adapt.js` swaps each marker for the stored text at load.